Could an attacker see the contents of MCP requests after copying one credential from a Claude Enterprise MCP tunnel? If that credential is a connect token and it's all they have, no. Even while connections opened before the revoke are still alive, the attacker can only take the requests, which may then fail. That assurance covers possession of the token alone. When anything else could be exposed too, such as stored keys, a host or an Owner's account, check when to respond to a compromise.